**Q: A teammate keeps saying "configuration" in our Claude API latency study. Does that mean the entire setup, caching and every other tweak included?**

The word is narrower than that. In the measured latency search for a Claude API workload, a configuration is one combination of three things: the model, the effort level and the thinking setting. Change any one of the three and you have a different configuration.

Those three are swept together in the third stage of the search, as model x effort x thinking. Caching belongs to the same stage, but it is measured first, before the sweep starts. All other changes come in the next stage, where each is measured once, and sets of them switched on together go by a different name: combinations.